`verify_charts()` is the Python function run in Step 6 (Quality Check) of Task 4 (Chart Generation) in the initiating-coverage skill, which is part of the equity-research plugin in Anthropic's financial-services repository. It performs three checks. First, it confirms that the four mandatory chart PNG files exist. Second, it counts files whose names start with `chart_` and end in `.png` and compares the count with a target of 25–35. Third, it checks file sizes. The count comes from this line:

```python
chart_files = [f for f in os.listdir('.') if f.startswith('chart_') and f.endswith('.png')]
```